**Q: Working in a terminal with no IDE autocomplete. What's a quick way to check what something is called in the Claude API's C# SDK?**

Search the installed assembly's text. This lists class and property names that contain a term, here "websearch":

```bash
strings ~/.nuget/packages/anthropic/*/lib/*/Anthropic.dll | grep -i websearch
```

Swap in any term; `-i` makes the match case-insensitive. The command is fast and is enough for locating class and property names.

It has one blind spot. Wire-format names, the snake_case field names the API itself uses such as `output_tokens` or `stop_reason`, do not appear in `strings` output, because the DLL stores them differently. An empty result for a snake_case name doesn't mean the field is missing; its C# property is the PascalCase form, such as `response.StopReason`.